**Finding text in a Claude Code transcript**

To look for something in a Claude Code session's transcript, the sequence is `Ctrl+O` to enter transcript mode, then `/` to search, then `n`/`N` to move among the matches. The `/` search key belongs to transcript mode, so `Ctrl+O` comes first. This capability, called transcript search, was introduced in Claude Code 2.1.83, released March 25, 2026.